**Q: I've been reading how the financial advisors plugin handles connector status. My understanding is that a connector showing `connected: true` can still be unusable in a given chat. Is that correct?**

Yes. When `ListConnectors` returns entries, the portfolio-rebalance-review skill in Anthropic's Claude for Financial Advisors plugin tells Claude to read the `enabledInChat` field rather than `connected`. An entry with `connected: true` and `enabledInChat: false` is authenticated but switched off for that chat. In that case Claude is to tell the advisor they can enable it in the chat, not report the system as unconnected.

The skill also covers the absent case: if `connected` is missing or `null`, the status is unknown, which is different from disconnected.